**Q: Can one hookify rule look at both the file name and what's being written into it?**

Yes. Hookify, a plugin in Anthropic's claude-plugins-official repository, defines hooks as markdown files with YAML frontmatter, and a rule can check several fields at once through a `conditions` list. Each condition has a `field` to inspect, an `operator` that says how to compare, and a `pattern`. All conditions must match for the rule to trigger.

```markdown
---
name: warn-sensitive-files
enabled: true
event: file
action: warn
conditions:
  - field: file_path
    operator: regex_match
    pattern: \.env$|credentials|secrets
  - field: new_text
    operator: contains
    pattern: KEY
---
```

This rule fires only when the path matches the regex and the new text also contains `KEY`. A match on just one of the two conditions does nothing.